An online bookstore keeps its catalog in Google Cloud, while the sample instructions that a contractor left behind mention only Amazon S3. The developer of its reading-suggestion assistant on Claude Platform worries that she must open an AWS account just to hold workspace data.

She doesn't have to. On Claude Platform, customer-owned storage for Enterprise Frontier Safeguards (EFS, in beta) works with an Amazon S3 bucket or a Google Cloud Storage bucket. Customer-owned storage means the data stays in a bucket in the customer's own cloud account.

The order of work is the same for both providers. First she creates the bucket, its key, and its roles. Then she connects them in the Claude Console. On Google Cloud Storage the roles are custom roles, and she also creates grants to Anthropic's accounts, which give Anthropic access to the bucket.